**The Default environment for Claude Code scheduled tasks**

The **Default** cloud environment uses **Limited** network access with **Allow package managers** checked. Runs of a Claude Code cloud scheduled task (formerly a routine, in research preview) in this environment reach the default allowlist of hosts. A request to a blocked host fails with an error such as a `403` or `ENOTFOUND`. One exception applies: the default allowlist isn't used if your organization has the unified HIPAA configuration applied.